# Design note: one Claude API error policy for Go and Rust services

**Context.** Two services call the Messages API, one through the Anthropic Go SDK and one through the Anthropic Rust SDK. They should react alike to spend caps, rate limits and overload. Below, `apierr` is Go's `*anthropic.Error` filled by `errors.As()`, and `error` is the value bound by Rust's `CallError::Api(error)` pattern.

**Decision 1: test the error code before the status.** An error code names one cause of an error, and on the Messages API it separates the monthly spend cap from an ordinary 429.

| Test | Go | Rust guard |
| --- | --- | --- |
| Spend cap | `apierr.ErrorCode() == anthropic.ErrorCodeEnforcedSpendLimitReached` | `error.error_code() == Some(&ErrorCode::EnforcedSpendLimitReached)` |
| Any 429 | `apierr.StatusCode == http.StatusTooManyRequests` | `error.kind() == ApiErrorKind::RateLimit` |

Go defines a separate constant for each code. Rust keeps `ErrorCode` in `anthropic::error`. Since the earliest matching arm wins in Rust, the code guard goes above the status guard.

**Decision 2: put status ranges last.** Rust offers `error.is_client_error()` for all 4xx responses and `error.is_server_error()` for all 5xx responses. These guards are broad, so they follow the specific ones. The Go service compares `apierr.StatusCode` for the same purpose.

**Decision 3: detect overload by type.** Anthropic's SDKs classify errors by HTTP status and error code, and not by the `error.type` field in the error body. A response with status 503 and type `overloaded_error` is therefore treated as a 5xx and does not count as a 529. A rule that looked only for 529 would miss it, so both services read the type: `Type()` in Go and `error_type()` in Rust.

**Future ports.** The same value is `type` in Python, TypeScript and Ruby, `Type` in C#, `type()` in Java, and `getType()` in PHP.